Rori is Rising Academies' student-facing math tutor. It teaches through a mix of pre-written lesson plans and dynamically generated conversations. Within Rori, Claude evaluates open-ended responses and recognizes correct answers despite varied formatting, so students can express their solutions in different ways. Anthropic's customer case study says this approach makes the learning experience more effective than traditional multiple-choice formats.